**Following one request: from a Kubernetes pod's Python code to an Anthropic access token with Idira SWA**

This trace covers a pod that uses a token provider, a function that fetches a JWT-SVID from the agent of Idira Secure Workload Access (SWA). The JWT-SVID is a short-lived token that Workload Identity Federation exchanges for access to the Claude API.

```python
import os
import anthropic
from anthropic import WorkloadIdentityCredentials
from spiffe import JwtSource  # pip install spiffe

AUDIENCE = "https://api.anthropic.com"
jwt_source = JwtSource()


def fetch_jwt_svid() -> str:
    svid = jwt_source.fetch_svid(audience={AUDIENCE})
    return svid.token


client = anthropic.Anthropic(
    credentials=WorkloadIdentityCredentials(
        identity_token_provider=fetch_jwt_svid,
        federation_rule_id=os.environ["ANTHROPIC_FEDERATION_RULE_ID"],
        organization_id=os.environ["ANTHROPIC_ORGANIZATION_ID"],
        service_account_id=os.environ["ANTHROPIC_SERVICE_ACCOUNT_ID"],
        workspace_id=os.environ.get("ANTHROPIC_WORKSPACE_ID"),
    ),
)
```

**The connection.** `JwtSource()` from the `spiffe` package connects to the address in `SPIFFE_ENDPOINT_SOCKET`. In Kubernetes that value is `unix:///tmp/swa-agent/public/api.sock`, visible because a `hostPath` volume mounts `/tmp/swa-agent/public` at the identical path in the application container. Access to the socket needs restricting, since a process able to fetch the JWT-SVID can act as this workload on the Claude API.

**The trigger.** The client holds the function through its `credentials` argument. Whenever the Anthropic Python SDK needs a new access token, it calls `fetch_jwt_svid`.

**The fetch.** `fetch_svid` takes `audience` as a set of strings, and the function returns `svid.token`. The set has one member on purpose: if another service's audience were added, that service could present the same JWT-SVID to Anthropic.

**The check.** The federation rule compares the token's audience with `https://api.anthropic.com`. It does so even when the rule was written without an `audience` field.